**Someone told me per-workspace limits for Claude are API-only these days. True? I don't have an Admin API key.**

That's mistaken. Workspace rate limits can be edited by hand in the Claude Console:

1. Open the Rate limits page (`platform.claude.com/spending/rate-limits`).
2. Choose the workspace from the **Workspace** dropdown menu.
3. Click **Edit** next to the model whose limit you want to change.

The Rate Limits API is the programmatic route to the same settings, meant for cases like provisioning automation, and its endpoints require Admin API credentials. A workspace override doesn't give a workspace more than the organization has, because the lower of the override and the organization-level limit applies.